**The Claude Platform Pricing page**

Pricing, at https://platform.claude.com/docs/en/about-claude/pricing, is the Claude Platform page that carries the full price list. It includes batch discounts and prompt caching rates. For Claude Opus 5.5, the base prices are $4 per million input tokens and $20 per million output tokens, a cache read costs $0.20 per million tokens, and the Batch API takes 50% off input and output. Cache read prices differ by model, so the Claude Opus 5.5 figure does not carry over to every Claude model.